Suppose a developer rewrites an agent's system prompt, reloads a saved Claude Fable 5.2 conversation, and receives a 400 error. A likely cause is the prefix check, which a resumed conversation can fail once its `system` value, its `tools` definitions, or any earlier message has been altered. To avoid the error, leave stored conversations as they are and roll out the revised prompt or tool description only when a fresh conversation starts.